**Audit Report: Claude Models Named in an Inherited Codebase**

A team took over seven services that call the Claude API and searched them for model references. The search turned up these IDs:

```text
billing-notes    claude-opus-4-1-20250805
legal-drafts     claude-opus-4-20250514
support-chat     claude-sonnet-4-5-20250929
faq-writer       claude-3-7-sonnet-20250219
ticket-router    claude-3-haiku-20240307
log-tagger       claude-haiku-4-5
research-agent   claude-fable-5
```

**Must change.** Five of the seven name retired models, meaning models that are no longer available.

- `billing-notes` and `legal-drafts` use Claude Opus 4.1 and Claude Opus 4 (also written Opus 4.0). The suggested replacement for both is `claude-opus-5-6`.
- `faq-writer` uses Claude Sonnet 3.7, which is retired along with Sonnet 3.5 and Sonnet 4 (4.0). All three move to `claude-sonnet-5-6`.
- `support-chat` uses Claude Sonnet 4.5, retired on Anthropic-operated platforms, and also moves to `claude-sonnet-5-6`. Amazon Bedrock's `bedrock-runtime` still serves Sonnet 4.5, but this service calls the Claude API, so that exception does not help it.
- `ticket-router` uses Claude Haiku 3. Haiku 3 and Haiku 3.5 are both retired, and `claude-haiku-5-5` is the suggested replacement.

**Can stay.** `log-tagger` runs on Claude Haiku 4.5, whose ID `claude-haiku-4-5` is valid and still served. `research-agent` runs on Claude Fable 5. Both `claude-fable-5` and its counterpart `claude-mythos-5` are older versions that remain in service, although `claude-fable-5-2` is the preferred choice for new work.

**Scope of these statuses.** They apply to the Claude API, Claude Platform on AWS, Claude Models on Google Cloud (Anthropic managed) and Microsoft Foundry. Amazon Bedrock and Claude Models on Google Cloud (Google managed) set their own schedules.